**Which Anthropic headers go on a Bedrock get-thread request?**

*Setting up my request to read a Managed Agents thread on Bedrock. Are there version or beta headers I should know about, and what values do they take?*

Two headers are accepted by the Get Session Thread (Amazon Bedrock) endpoint of the Claude API's beta Managed Agents interface, and both are listed as optional. `anthropic-version` is a string, and `anthropic-beta` is an array of AnthropicBeta values. Anthropic's curl example for `GET /anthropic/v1/sessions/{session_id}/threads/{thread_id}` sends both:

```bash
-H 'anthropic-version: 2026-10-21' \
-H 'anthropic-beta: managed-agents-2026-04-01'
```

The version value there is `2026-10-21`, and the beta value is `managed-agents-2026-04-01`.